A team asking whether a planned practice needs a privacy policy change gets one of three answers first: POLICY UPDATE REQUIRED, ADVISABLE or NO UPDATE NEEDED. The rest of the response sets out what the policy already covers, what it lacks (with the legal, reputational or consistency reason each gap matters and draft text to fill it), what conflicts, and timing. That response is the "Privacy Policy Check", the direct query output of the policy-monitor skill in the privacy-legal plugin, anthropics/claude-for-legal.